Does the workspace rely on App Attest? Does it run dreams in Claude Managed Agents, or sessions that are new or already in progress? Does it send Batch API requests under an organization with a Legacy Zero Data Retention (ZDR) arrangement? A yes to any of these questions matters on Claude Platform, because one change ends App Attest and dreams, can halt sessions, and blocks batches for such an organization. That change is switching off Anthropic Human Review, the inspection of automated safety findings by Anthropic's team.